A plugin that remains at its installed version while Code sessions start as usual can be the result of a firewall rule. In Claude Desktop on third-party (3P), a blocked marketplace host or plugin host doesn't prevent a session from starting, but Claude Code is unable to fetch the plugin from it. The feature that the block affects is automatic plugin updates.